What the Claude Console calls Ready, an activated bucket that no workspace uses, is `available` in the Admin API. Needs setup, a bucket that is registered but not yet activated, is `pending_configuration`. Active, with one or more workspaces set to use the bucket, is `active`. Draining, formerly used by at least one workspace and now by none, is `draining`. For your own Amazon S3 bucket in the Enterprise Frontier Safeguards beta, these values appear in `status.type`.